A hook in a Claude Code mod can work in a live session yet find its setup missing under `claude plugin test`. The cause is how each test begins: the module has just been loaded, its top-level variables still carry their initial values, and none of its hooks have run. That includes the hook for `session.start`. A test whose target depends on that setup has to trigger `session.start` first by calling `$.session.start` on `$`, the test's object that acts as Claude Code.